`/v1/models/claude-opus-4-8` on `api.anthropic.com` is the raw HTTP path for one model's record in the Claude Models API, here Claude Opus 4.8. The request carries an `x-api-key` header and an `anthropic-version` header:

```bash
curl https://api.anthropic.com/v1/models/claude-opus-4-8 \
  -H "x-api-key: $ANTHROPIC_API_KEY" \
  -H "anthropic-version: 2026-10-21"
```

The JSON reply contains `id`, `display_name`, `max_input_tokens`, `max_tokens` and `capabilities`.